**The `"document"` object for PDFs (Claude on Amazon Bedrock)**

The `"document"` object is the item in a message's content list that carries a PDF to Claude on Amazon Bedrock. It takes the place that an `"image"` object holds when a picture is sent. The overall process resembles image handling, but the document specification has important differences. In Python, with `file_bytes` holding the PDF's binary data, the object is written this way:

```python
{"document": {"format": "pdf", "name": "earth", "source": {"bytes": file_bytes}}}
```